**Q: Claude's instructions in one Slack channel seem stitched together from several places. How do I find out who contributed what?**

Claude Tag joins every level's text, and its API (beta, Claude Enterprise organizations only) reports the contributors. In `sources`, the entry for `instructions` is a list, unlike the other settings. It names every level that contributes text, broadest first, and is empty when none does. Read with `include_inherited=true`, because a stored-values read can name only the channel or workspace itself.

The list gives the order, not the point where one level's text ends. For a single level's wording, read that level's stored values. The organization's Slack defaults are the exception: view those in claude.ai.